A self-employed carpenter is representing himself in a dispute over an unpaid invoice. He wants to read actual court opinions with Claude's help, but he suspects that legal research tools are meant only for people with law degrees.

The CourtListener listing in the Claude marketplace names people in his position directly. It describes the plugin as "Suited for attorneys, legal researchers, journalists, academics, and pro se litigants who need fast, reliable access to primary legal sources." A pro se litigant is a person who handles a case without a lawyer, as the carpenter is doing, and primary legal sources are the original materials, such as court opinions. Attorneys are only one of the five groups named. The plugin, built and operated by the nonprofit Free Law Project, connects Claude to millions of U.S. court opinions, and he can add it through "Add to Claude" on the listing.